An organization that sends Claude Desktop prompts, responses, and files to its own inference provider keeps that data path if it moves from MDM or a bootstrap server to the Enterprise Admin Console. With all three methods, that content goes to the provider. Under console management, the list of users and the settings that administrators save are held by Anthropic. Token and session counts from the apps are added to what Anthropic holds only if usage analytics is turned on.